Words flow smoothly into Dana's travel-booking app as Claude replies. When Claude calls her flight-search function, though, the stream stutters and her JSON parser chokes on the fragments. She has added a retry that fires on every pause.

This matches how streaming from the Claude API was described in the evaluation recorded in the Claude Cookbook's retrieval augmented generation guide (July 2, 2024). A delta is an incremental update to a content block. Text deltas are simple text updates. Deltas for tool_use blocks instead carry partial JSON strings for the `input` field, so a single fragment is only part of the tool's input.

Delays may also occur between tool_use streaming events, because the model emits one complete key-value pair at a time. Dana should treat such pauses as possible normal behavior and collect the partial strings before parsing them.